If setup created the certificate authority (CA) for your MCP tunnel in Claude Enterprise, you are on the setup token option. Look inside the install itself for the server certificate's expiry date, and confirm there that the daily renewal is running. For the CA, turn to the tunnel's page in claude.ai, note the date, and replace the setup-created CA ahead of it.